**Q: New to Google Cloud here. Where do I actually sign up for Anthropic-managed Claude, and how do I find that page again tomorrow?**

Start in Google Cloud Marketplace (`console.cloud.google.com/marketplace`) and look for the listing named **Claude Models on Google Cloud (Anthropic managed)**. Click **Subscribe** and finish the purchase flow. After that, go back to the same listing and click **Manage on Console**, which takes you to the Claude page in the Google Cloud console.

For later visits, you can go straight to the Claude page:

```
https://console.cloud.google.com/agent-platform/claude-platform
```

Choose your project there first, and then choose **Anthropic managed**.